`external_storage.recovered` is the organization webhook event that Anthropic sends when a bucket used as customer-owned storage passes its daily check again. Its counterpart, `external_storage.failed`, is sent when the bucket fails that daily check. Both event types were added on November 23, 2026 to organization webhooks, a Claude Platform feature in beta. Together they report when a customer-owned storage bucket starts failing the check and when it returns to passing.